# Decision Guide: Which Webinar Controls Belong to Which Role

An app built on the Zoom Meeting SDK has to match its controls to the user's role. The guidance here comes from the Zoom plugin's Meeting SDK webinars reference in Anthropic's knowledge-work-plugins repository.

**Is the session a meeting or a webinar?** Meetings hold a maximum of 100-1000 participants and use the roles host, co-host and participant. Webinars reach a maximum of 500-50,000 participants and use host, panelist and attendee. The questions below apply to webinars.

**Which role does this user hold?** In the Web SDK, handle the `user-updated` event and fetch the user with `client.getUser(userId)`. A true `user.isHost` means host, `user.userRole === 'panelist'` means panelist, and anyone else is an attendee.

**If the user is the host,** offer the host-only methods of `client.getWebinarClient()`:
- `promoteAttendee(userId)` makes an attendee a panelist, which allows video and audio.
- `demoteAttendee(userId)` returns the person to attendee.
- `allowAttendeeTalk(userId)` grants a temporary unmute, and `disallowAttendeeTalk(userId)` takes it away.

**If the user is a host or panelist,** offer Q&A answering. On the web, `answerQuestion(questionId, text)` on the object from `client.getQAClient()` is limited to these two roles. On iOS, `getAllQuestionList()` on the controller from `meetingService.getWebinarQAController()` gives hosts and panelists the questions.

**If the user is an attendee,** offer a way to ask. The web Q&A client reports availability through `isQAEnabled()` and submits with `askQuestion(text, false)`, where false means public. The iOS controller's version of `askQuestion` takes an `isAnonymous:` argument.

The web client also provides `getAllQuestions()`, and the `question-created` and `answer-created` events report new questions and answers.